`IFS= read -rs SMTP_PASSWORD` captures the SMTP password for self-hosted Claude Managed Agents on Kubernetes and keeps it out of shell history. Run it on its own, type the password and press Enter. Then add the value to the `cma-server-keys` Secret:

```bash
[ -n "$SMTP_PASSWORD" ] && printf '{"data":{"CMA_MAIL__PASSWORD":"%s"}}' "$(printf %s "$SMTP_PASSWORD" | base64 | tr -d '\n')" \
 | kubectl -n cma-server patch secret cma-server-keys --type merge --patch-file /dev/stdin
unset SMTP_PASSWORD
```

This merge patch keeps the Secret's other keys and prints `patched` when it works. Use the `server.secretName` value as the Secret name if it's set, and the earlier names if your values file has `earlierNames: true`.